**Q: Where's the reasoning text in `agent.thinking` events? Mine look empty.**

They aren't broken, because that event has no text to give. In Claude Managed Agents (beta), `agent.thinking` indicates that the agent is making forward progress via extended thinking. It is a progress signal, not a content carrier, and it has just three fields: `type` (always `"agent.thinking"`), `id`, and `processed_at`, the date-time when the thinking was produced.

It suits something like a "working" indicator in your interface. For the words the agent actually replies with, read the `content` array of `agent.message` events, which come from the same `GET /v1/sessions/{session_id}/events` endpoint.